**How can I tell whether the eval for my skill is too vague?**

Compare two gradings of one result. An eval lists the attributes of a good output and what passing looks like for each. In the method from Claude Academy's AI Fluency for Scientists (beta) course, you run the skill in a new chat, grade the result yourself first, and then ask Claude in that same chat:

```text
Grade that result against this eval:

[your eval]

Give me pass or fail for each line, with the evidence.
```

Look for lines where your grade and Claude's grade differ. A disagreement means that the line is too vague, so rewrite it.